**Finance wants Claude API costs split by department. What's the mechanism?**

*Each department also needs a different level of access. We haven't decided yet whether we'll run on a cloud provider.*

Give each department its own Claude Platform workspace, which handles both cost allocation and access control. As an example, engineering can have developer access, data science can hold its own API keys, and support can get limited access for customer tools.

Your open platform question matters here. This design depends on workspace roles and API keys, and both work differently on Claude Models on Google Cloud (Anthropic managed) and on Claude Platform on AWS. If either is a candidate, check how access works on that platform before you plan the workspaces.